**I haven't added any regulators yet. Will `/reg-feed-watcher` just pull a default set so I can see how it looks?**

No. An empty watchlist is a stop condition for the reg-feed-watcher skill in Anthropic's claude-for-legal regulatory-legal plugin. The watchlist names the regulators you follow, and the skill directs Claude to halt and say: "The watchlist in your configuration is empty. I can't pull feeds without knowing which regulators to watch." Claude then asks you to add at least one regulator. You can do that by rerunning the setup interview:

```
/regulatory-legal:cold-start-interview --redo
```

Editing `~/.claude/plugins/config/claude-for-legal/regulatory-legal/CLAUDE.md` by hand is the other route that the message offers.